Nadia consults for several clients, each with a separate repository. Yesterday she connected a tool server to Claude Code and it worked. Today, in another client's folder, typing `/mcp` shows `No MCP servers`.

The likely cause is that she ran `claude mcp add` from a different project. By default the command registers an MCP (Model Context Protocol) server at local scope, which ties it to the project where it was added. That means the repository root, or the exact directory if she wasn't in a git repository.

She has two fixes. One is to add the server again from the project she is in now. The other is user scope, which isn't tied to any project, shown here with the Claude Code docs server:

```bash
claude mcp add --scope user --transport http claude-code-docs https://code.claude.com/docs/mcp
```

A user-scoped server stays private to her and is active in all her projects.